**Wrapped commands, `find -delete` and macOS `/private` removals**

A denied command placed behind an exec wrapper such as `sudo`, `env`, `watch`, `setsid` or `ionice` began matching Claude Code's Bash deny rules on April 17, 2026. Two allow rules were narrowed that day as well. Using `find` with `-exec` or `-delete` lost automatic approval under `Bash(find:*)`. Removals on macOS aimed at `/private/etc`, `/private/var`, `/private/tmp` or `/private/home` counted as dangerous under `Bash(rm:*)`. All three security changes shipped in Claude Code 2.1.113.